A product designer for a helpline wants staff to get quick answers mid-conversation, yet does not want an AI model seeing what callers say. RAINN's CTO, William Bondurant, described a plan for this in an interview with Anthropic. The next build he said he wants is a real-time search sidebar for RAINN's support specialists, the trained staff of the National Sexual Assault Hotline, modeled on how the Claude plugin appears in Excel, Word or PowerPoint. The specialist would ask a question, and the sidebar would answer from RAINN's own information database. It would surface what the specialist needs when they need it, without storing anything and without Claude ever reading the survivor's side of the conversation. He described it as a roadmap item, not a shipped feature.